A catering manager has Claude on her screen and only wants to glance at this week's task list. She has no question yet, and typing a request just to make the app appear feels like a detour.

She can skip the request. Under the update to Claude's interactive connectors that Anthropic announced on November 10, 2026, users can open a connected tool directly, without having to write a Claude prompt. A connected tool is one the user has already connected from Claude's directory, and opening it this way depends on its connector supporting the new features.

The manager opens the tool and reads through her list on her own. If she later wants Claude's help with something she sees there, she asks from the same screen.